Support staff at a software vendor paste agent references into a ticket form, and typos keep slipping through. Ravi, who maintains the form, wants to reject malformed entries before anyone goes looking for them on AWS.

In the List Agents response of Claude Managed Agents on Amazon Bedrock (beta), each agent's `id` is its unique identifier, and it matches a fixed regular expression that Ravi can use as the form's check:

```
^agent_(local_)?01[1-9A-HJ-NP-Za-km-z]{22}$
```

An ID starts with `agent_`, optionally continues with `local_`, then has `01` and exactly 22 more characters. Those 22 are digits and letters, excluding `0`, capital `I`, capital `O` and lowercase `l`. A valid example is `agent_011CZkYpogX7uDKUyvBTophP`. The pattern only tests the shape of the text, so to confirm that an entry names a real agent, Ravi compares it with the `id` values returned by `GET /anthropic/v1/agents`.